Yuki is building a tutoring agent for statistics students. It needs to run calculations during a lesson, and it needs to remember from one week to the next what each student has covered.

Two tools on the Claude Platform, which Anthropic made generally available on February 17, 2026, fit these needs. The code execution tool provides a sandbox where agents run code during a conversation to filter context, analyze data, or perform calculations. That handles the arithmetic in a lesson. The memory tool stores and retrieves information across conversations through a persistent file directory. An agent can then retain context without keeping everything in the context window, the text a model reads at once. Yuki can use code execution for work inside a single session and memory for the notes that must last until the next one.